Halfway through reviewing a finding with Claude, a security operations lead wants to leave a note for the next shift. She has also spotted a role that needs changing. She wonders whether her AI assistant can only read the security data or can make changes too.

With the Reco connector from the Claude marketplace, Claude is not limited to reading. Reco's MCP server connects Claude to her organization's Reco tenant for plain-language queries, and the listing adds that "Claude can also take action, like adding comments or updating a role." Those two examples match her needs: a comment carries the handover note, and a role update handles the second task. She can ask for both in the conversation where she queried the data. The connection runs on either OAuth, which mirrors her existing Reco permissions, or a scoped API key meant for automated workflows.